**Q: Security search on the analytics platform errors out during /pre-meeting. What's Claude supposed to do?**

The /pre-meeting skill of Claude for Financial Advisors treats that as the end of the analytics for this prep. If the platform refuses the search, or answers with an error in place of the resolutions, no position can be keyed and there is no portfolio to build. Normally Claude asks the advisor's permission before saving a portfolio to the platform. Here the skill tells it not to ask, not even as an offer that waits for the search to start working. Claude goes on as it would for a write that fails, and its closing message names the failed search as the reason the analytics are out of the prep.